After getting a good answer from an AI chatbot about regional sales trends, Priyanka, a sales analyst, still spent the evening copying it into slides and a spreadsheet. She wondered why the helpful part ended just when the tedious part began.

Anthropic describes this exact gap in its June 5, 2026 article on Claude Cowork. In Anthropic's account, most AI tools are conversational: a person asks a question and gets an answer, but turning that answer into something useful, such as a deck, a doc, a spreadsheet or an email, is still manual. Anthropic sets Claude Cowork, its knowledge work agent, against that pattern. It lets the user delegate the follow-through to Claude, which carries multi-step tasks through to real deliverables. Priyanka would describe the slides and spreadsheet as the desired outcome, and Claude would lay out the steps and do the work.